Three hours after it was generated, a bearer token for Claude on the `bedrock-mantle` endpoint might already be unusable, even though the limit for its type is 12 hours. That happens when the AWS session behind it has ended, since the earlier of the two events decides. The same type of token also works in its region of origin only, and it can do just what the generating IAM identity is permitted to do. These traits identify the short-term Amazon Bedrock API key used with Claude in Amazon Bedrock.